An AWS developer whose Claude Mythos 5.2 turns need more time than one request allows doesn't have three platforms to weigh. Neither Claude Platform on AWS nor Amazon Bedrock names that model for the Resumable Messages beta, which lets one assistant turn span several Messages API requests. The remaining choice is Amazon Bedrock (bedrock-runtime), called with InvokeModel. Converse won't work for this feature, and AWS GovCloud is excluded.